A developer who wants a vulnerability check before committing code can run one locally, and the same check can also be run in CI (continuous integration). Both uses are supported by Scan Changes, which examines a pull request, a single commit, or the changes on a branch. It is one of the options in the Claude Security plugin for Claude Code, currently in beta.